**Q: Someone sends a picture in my Zoom Video SDK web chat. How do I show it inline?**

Use `downloadFile` on the chat client and pass `true` as the third argument, which gets the file as a blob. `URL.createObjectURL(blob)` then turns the blob into a URL you can use to display the image or build a download link. Called with only the message ID and file URL, `downloadFile` downloads the file from the chat message and returns a cancel function. The chat guide in the partner-built Zoom plugin for Claude shows both forms:

```javascript
const cancelFn = await chatClient.downloadFile(messageId, fileUrl);

// Or get as blob for display
const blob = await chatClient.downloadFile(messageId, fileUrl, true);
const url = URL.createObjectURL(blob);
```